**Earnings and transcripts in S&P - Deterministic Retrieval: which tools?**

Four of the plugin's 22 tools cover this area. Three carry "earnings" in their names: `get_earnings_from_identifiers`, `get_latest_earnings_from_identifiers` and `get_next_earnings_from_identifiers`. The fourth is the transcript tool, `get_transcript_from_key_dev_id`, whose name ends in `_from_key_dev_id` where the earnings tools end in `_from_identifiers`.

The Claude marketplace listing for this Kensho-built plugin counts transcript intelligence among the uses it considers ideal, together with company-specific research, financial analysis and multi-entity comparisons on S&P Global data.